**We like Claude Fable 5.1 for our long agent runs, and sales keeps adding new clouds. Is there anywhere it can't summarize in the background?**

There is one gap: Microsoft Foundry (hosted on Azure). Claude Fable 5.1 is listed for background compaction (beta), where the conversation continues while a summary is written, on the Claude API, Amazon Bedrock, Amazon Bedrock (bedrock-runtime), Claude Platform on AWS, Claude Models on Google Cloud (Google managed) and Microsoft Foundry (hosted on Anthropic). Claude Fable 5 and Claude Opus 4.7 follow the identical pattern, so switching to either of them wouldn't close the gap: all three are on every platform's list except the Azure-hosted Foundry one.